**Q: When is the best time to choose a model and an effort level in Claude Code?**

Choose both before you start the session, according to Lydia Hallie's August 14, 2026 article. The effort level controls how much thinking the model does per turn. Changing either setting mid-conversation can bust the prompt cache, the stored server state that makes the conversation history cheap to resend, and that can increase token cost. Both commands also remember your last pick as the default for the next session, so the article suggests running each once in a fresh session to see what you're actually on and to make the decision deliberate:

```
/model
/effort
```